For an edit to `.claude/my-plugin.local.md` to take effect, the user has to save the file, exit Claude Code and start it again with `claude` or `cc`; the new settings load after that. Hooks cannot be swapped in the middle of a running session, and changing a plugin's settings file calls for a restart. A plugin's README should spell out these steps for users. Both the restart rule and the README advice come from the plugin-settings skill of the plugin-dev plugin in anthropics/claude-plugins-official.